**Decision Guide: Matching a Team's Need to a Claude Tag Capability**

Claude Tag is Anthropic's product that puts Claude into Slack, where teammates address it as @Claude. Each situation below points to the capability that fits it.

**If the work is too large to finish in one sitting,** hand it over as a long-running task. Claude Tag can carry complex tasks that take days, leaving the requester free for other projects. Along the way Claude follows up or asks for input, and it comes back when the job is done.

**If a channel keeps being neglected for lack of time,** ask Claude to manage it. Anthropic says Claude Tag can monitor backlogs, triage alerts and surface the items a human needs to review, so that work that keeps slipping can be completed.

**If different channels need different working styles,** use skills and instructions, which shape how Claude operates in each channel.

**If the team wants actions taken and not only answers,** give Claude access to tools and data. It can then act on the team's behalf and post the results.

**If the work lives in a tool with an API,** have an admin configure that tool using Agent Identity. Claude then acts under its own identity in the organization's systems, and it can query, act and report back in the thread where the work is happening. Admins configure access once, and other teammates simply type @Claude.

**If the output has to take a particular form,** ask for it. Claude can share work in the format the team needs, right in the thread.